The Kubernetes MCP Server in the Claude plugin marketplace on claude.com provides eight tools that neither begin with the `kubectl_` prefix nor deal with Helm charts:

```
ping
cleanup
explain_resource
list_api_resources
node_management
exec_in_pod
port_forward
stop_port_forward
```

They appear in the same Tools list as the kubectl and Helm tools of this server, which connects to a Kubernetes cluster and manages it.